Financial and talent analysis come from separate subagents when the chief of staff agent in Anthropic's claude-cookbooks repository prepares a strategic brief. The section headings in the command's prompt show which subagent handles which part:

```markdown
## Financial Analysis (via financial-analyst)
## Talent Perspective (via recruiter)
```

Financial Analysis therefore goes through `financial-analyst`, while Talent Perspective goes through `recruiter`. The slash command that directs Claude to coordinate with both of them in this Claude Agent SDK example is `strategic-brief`.